Suppose a Core Maintainer of the Model Context Protocol (MCP) sees a written proposal to change the project's governance arrive on a Monday and is asked to vote on Wednesday. He has barely read it and wants to know whether he is owed more time.

Under SEP-2085, the proposal created 2025-12-05 that set MCP's amendment procedure and reached Final status, he is. Every governance amendment must allow a comment period of at least five days before voting, so a vote two days after submission comes too early. The stated reasoning for five days was that it allows for at least one meeting cycle while enabling timely decisions. Once the period has passed, the amendment is decided by recorded vote and needs two-thirds of all Core Maintainers.

SEP-2085 preserves the rule as accepted and does not reflect changes made after finalization.